**Raw media formats in the Zoom Video SDK**

Raw data, in the vocabulary of the Zoom plugin's Linux Video SDK guide, is uncompressed and unprocessed media. It comes in three kinds. Video is delivered in YUV420 (I420), audio is delivered as PCM 16-bit samples, and share data is delivered in YUV420 just as video is.

*Video and share.* A YUV420 frame is stored as three separate planes. The Y plane holds luminance, the brightness information, at the full resolution of the frame. The U and V planes hold chrominance, the color information, and each of them has 1/4 of the resolution. In the guide's illustration, a Y plane of four rows with eight samples each is paired with U and V planes of two rows with four samples each.

The guide explains the choice of YUV420 with three arguments. The first is efficiency: a pixel takes 12 bits, compared with 24 in RGB. The second is that it is a standard, used by video codecs including H.264, VP8 and VP9. The third comes from human vision, which is less sensitive to color than to brightness, and color is the part stored at lower resolution.

*Audio.* The raw audio described in the guide is PCM 16-bit mono at 32 kHz. Its properties are these:

- The sample rate is 32000 Hz.
- The bit depth is 16 bits per sample.
- There is 1 channel.
- The buffer is a `char*` array of signed 16-bit integers.

The buffer's declared type is `char*`, but the values it carries are 16-bit signed samples.